After a review session, a project manager named Owen asks where the decisions about each business rule ended up. He opens the rules document and finds it unchanged, which makes him think the work was lost.

Nothing was lost. The rule review deck in the code-modernization plugin's early-access live pane for Claude Code never edits `BUSINESS_RULES.md`, the file that the agents wrote. Verdicts are kept apart from it, in two files. One is `analysis/<system>/RULE_REVIEWS.json`, where `<system>` is the name of the system being modernized. The other is a readable `RULE_REVIEWS.md`, with these columns:

```
Rule | Verdict | When | Title | Note
```

Owen opens `RULE_REVIEWS.md` and finds each reviewed rule with its verdict, the time it was given, its title and any note from the reviewer. The extracted rules and the human judgments on them remain in separate files.